**What the Claude Gateway Terraform module leaves to the network team**

The Claude Gateway Terraform module for Cloud Run does not provision the private-access networking that on-prem clients need, namely the Private Service Connect endpoint, the Cloud DNS private zone for `run.app`, and on-prem routing. Cloud Run does not create these pieces either. They are owned by the operator or the network team and are normally managed centrally in the network/hub project, which is why the module omits them. Its README advises validating that they are in place before relying on internal ingress.